Every message that an app's users send to its Claude-powered support chatbot turns into API traffic under the app maker's organization, not under the users themselves. Left undifferentiated, one user's activity can bring a restriction or a ban on the company behind the app. The Claude API calls such users end customers, since they reach Claude through someone else's product, and the feature meant for this situation is user profiles.